**Q: I'm new to writing Claude Code commands. If someone runs mine without saying which operation they want, I assume the plugin-dev guidance is to pick a default and carry on?**

No. The "contextual help" pattern in `documentation-patterns.md`, a reference file of the plugin-dev plugin's command-development skill in Anthropic's claude-plugins-official repository, stops instead. It tests whether the first argument is empty, says no operation was specified, lists the available operations with short descriptions, shows the usage line and examples, points to `/command help` and exits. The command continues only if an operation is provided. The excerpt below leaves out the examples:

```markdown
if [ -z "$1" ]; then
  **No operation specified**

  Available operations:
  - analyze: Analyze target for issues
  - fix: Apply automatic fixes
  - report: Generate detailed report

  Usage: /command [operation] [target]

  Run /command help for more details.

  Exit.
fi
```